A developer preparing to list a plugin in Anthropic's directory should know how long the plugin retains data and whether people under 18 are an intended audience. They also have to state if personal data is read or stored, and if any data goes to services beyond the plugin's declared connectors. The portal at claude.ai/directory/manage collects these answers on the **Data handling** step.